**Q: A colleague told me inference hooks only screens what employees type, so anything a tool sends back goes straight to the model unchecked. True?**

Your colleague is mistaken. Inference hooks, Anthropic's inline data loss prevention feature for Claude Enterprise, runs the same allow-or-deny check on tool calls that it runs on prompts. When Claude calls a tool, the tool's response is checked by the organization's security server before it is sent back to the model. This includes tools connected through MCP, skills and plugins. For example, a result returned by an MCP-connected tool is inspected first rather than passed directly to the model. The feature launched in beta on August 5, 2026.